**Q: I built a router that picks a Claude model turn by turn within each conversation. Are there hidden costs?**

There are two. Changing models in the middle of a Claude API conversation cold-starts the prompt cache, so the cached prefix built up so far doesn't carry over. And where the new model cannot read the previous model's thinking blocks, the conversation continues without that reasoning.

Any multi-model design that routes a single conversation between models inherits both costs, your router included. Make the model choice between conversations, not inside one. If the goal is spending less on routine turns, consider varying effort between user turns with the per-message effort form, which keeps the cached prefix where it's accepted. Validate that on your eval like any other tradeoff.